A grant-search service shows a progress bar while an agent-written program checks many funding databases in parallel. The developer needs to know when each worker is finished and has been hunting for a message that holds the value each one handed back.

In Claude Managed Agents (beta), those workers are session threads of a workflow run, where the server runs a program written by the primary thread's agent. The signal that one is done is its `session.thread_status_terminated` event, which arrives on the primary thread's stream at `/v1/sessions/{session_id}/events/stream`. The progress bar can note each `session.thread_created` that carries the run's `workflow_run_id`, then advance as those threads terminate.

The hunt for the return value can stop. No event records the result that a run thread returned to the workflow, so the interface can mark a worker as done but can't read its returned result from an event.